Priya, a freelance developer, maintains websites for several clients on Netlify and does much of her daily work through an AI agent. She is tired of leaving that conversation whenever a hosting task comes up, and she asks how much of the hosting platform her agent could reach.

The Netlify plugin in the Claude marketplace makes a broad claim on this point. Its listing describes the plugin as "The full power of the Netlify platform available from your AI agent." That wording is the listing's own description. The same listing gives concrete examples of its scope: creating, deploying and managing websites, creating secrets, enforcing access controls, and aggregating form submissions.

Priya can read the listing at claude.com/marketplace/plugins/netlify and use its "Add to Claude" option to bring the plugin into Claude.